A developer at a recipe app startup keeps an API key and a base URL exported in her everyday terminal for local experiments. She is about to restore a database backup for the team's self-hosted Claude Managed Agents stack on Docker Compose from that same terminal.

Those variables would leak into the deployment. Compose passes their values to the server, and the server uses them for model calls. She clears them while setting up the terminal:

```bash
unset ANTHROPIC_BASE_URL ANTHROPIC_API_KEY ANTHROPIC_AUTH_TOKEN
```

One more variable matters. A restore is done with idle cleanup turned off, and a value for `CMA_SANDBOX_WORKSPACE_KEEP` in the terminal can turn it back on. Before running `docker compose down`, she clears that too:

```bash
unset CMA_SANDBOX_WORKSPACE_KEEP
```

She then uses this same terminal for every `docker compose` command in the restore.